A town's snowplow-routing tool has a single "Next" button that appears whenever the agent stops. Some nights it works, and on other nights pressing it changes nothing.

The fix is to read why the agent stopped. Claude Managed Agents (beta) emits `session.status_idle` when the agent has stopped and is waiting for input, and the event's `stop_reason.type` determines the right response:

- `end_turn` means that the agent finished its turn or was interrupted. Send a `user.message` when there is more work, such as another district to route.
- `requires_action` means that one or more tool calls need an answer, such as a custom tool result or a confirmation. Answer each blocking call.
- `budget_reached` means that the session's tracked list cost reached its budget. Change or remove the budget, because no event you send resumes that session.

The tool therefore needs three handlers in place of the one button.